Two members of a marketing agency each upload a skill for themselves in Claude. Tomás sees his go through a security check. Hana's is never checked, and she shares it with three colleagues. Their administrator wants to know why the two were treated differently.

The agency is on Claude Enterprise and uses custom roles, so scanning of members' own uploads and edits follows the **Skill and plugin security scanning** capability. Tomás holds two roles, and only one has the capability. That is enough, because a member with several roles needs it in just one. None of Hana's custom roles has it, so what she uploads or edits for herself isn't scanned, either for her or for anyone she shares it with. To cover Hana, the administrator turns the capability on for at least one role she holds.